Calendars, internal documents, customer tickets, service health, codebases and saved memories are the six areas that the pre-built tools of the Agent SDK workshop (`anthropics/agent-sdk-workshop`) cover. Each area is one tool category, and in the same order the names are `schedule`, `knowledge`, `support`, `ops`, `code` and `memory`. A breakout chooses among them in its Python `config.py` through the `TOOL_CATEGORIES` list. An agent that handles tickets and cites internal docs would pick two.

```python
TOOL_CATEGORIES = ["support", "knowledge"]
```